# How to Break Out Claude Tag Spend in the Per-User Cost Report

Claude Tag is Claude in Slack. On a Claude Enterprise plan, the legacy endpoint `GET /v1/organizations/analytics/user_cost_report` (scope `read:analytics`) has three Slack-related fields, each populated only when you name it in `group_by[]`. The report includes only cost attributed to a user account. Claude Tag usage in Slack channels is left out, and one-to-one direct messages appear only for members who have connected a Claude account.

**1. Request the dimensions.**

```bash
curl -G https://api.anthropic.com/v1/organizations/analytics/user_cost_report \
    -H 'anthropic-version: 2026-10-21' \
    -H "Authorization: Bearer $ANTHROPIC_API_KEY" \
    -d 'starting_at=2026-09-01T00:00:00Z' \
    -d 'group_by[]=claude_tag_category' \
    -d 'group_by[]=claude_tag_user_id'
```

**2. Read `claude_tag_category`.** It is null for usage that is not Claude Tag. Accept unfamiliar values, because new categories may be added over time.

| Value | Meaning |
|---|---|
| `engaged` | A person addressed Claude in a channel or thread |
| `proactive` | Claude responded without being addressed |
| `scheduled` | A scheduled routine ran |
| `monitoring` | Claude was watching a channel it was asked to monitor |
| `dm` | Direct messages with Claude |

**3. Read `claude_tag_user_id` as a Slack ID.** Values look like `U0123ABCDEF` and are not claude.ai user IDs. Usage outside Claude Tag gives null, as does Claude Tag usage with no single attributed user, such as `monitoring` and `proactive` usage Claude initiated. Per-user rows can consequently add up to less than the Claude Tag total.

**4. Keep RBAC groups (teams) out of that request.** Grouping by `claude_tag_user_id` cannot be combined with `group_by[]=rbac_group_id` or the `rbac_group_ids[]` filter.

**5. Add `group_by[]=slack_channel_id` for the originating channel.** Expect null for usage outside Slack, for some Claude Tag usage with no channel recorded, and for usage recorded before channel attribution was enabled.